Aisha's onboarding checklist for new data engineers has four separate Claude Code setup steps: a dashboard pane, a file of team conventions, a connector to the warehouse, and a logging script that fires on events. People keep missing one.

She can package everything as a single Claude Code plugin. A plugin can hold all four kinds of extension together: mods (JavaScript or TypeScript functions that Claude Code calls in its own process), settings hooks (a shell command, HTTP request, or prompt run on a lifecycle event), skills (`SKILL.md` instruction files), and MCP servers (external processes or services that give Claude tools). Her pane becomes a mod that ships in the same plugin as the conventions skill and the warehouse MCP server. If `disableAllHooks` later stops the mod, the plugin stays installed and its skills, commands, agents, and MCP servers still load.